`httpx2.alias_httpx()` belongs in the very first lines of an application's entry point, right after `import httpx2`, when the application uses v1 of the Anthropic Python SDK and wants `httpx` imports to match the SDK's `httpx2` layer. Any later `import httpx` yields the `httpx2` module, so `httpx.Client is httpx2.Client` is true. Calling it after `httpx` was imported raises a `RuntimeError`, and libraries should never call it for their users.

```python
# the very first lines of your entry point
import httpx2

httpx2.alias_httpx()

import httpx  # this is now the httpx2 module

assert httpx.Client is httpx2.Client
```